**Where do I find the federation stuff in the Anthropic TypeScript SDK? I searched for `client.federation` and got nothing.**

It isn't a top-level resource. In the Anthropic TypeScript SDK, organization federation is a beta feature that lives under `client.beta.organization.federation`. That namespace holds two resources:

- `issuers`, reached as `client.beta.organization.federation.issuers`, which maps to the HTTP path `/v1/organizations/federation_issuers`
- `rules`, reached as `client.beta.organization.federation.rules`, which maps to the HTTP path `/v1/organizations/federation_rules`

Notice that the SDK names nest (`federation.issuers`) while the URLs use a single underscored segment (`federation_issuers`). Keep that in mind when you match request logs against your code.

```ts
const issuersApi = client.beta.organization.federation.issuers;
const rulesApi = client.beta.organization.federation.rules;
```